**Experimental stage of an MCP extension**

Experimental is the starting stage in the lifecycle of a Model Context Protocol (MCP) extension, an optional addition to the MCP specification. Any protocol change is allowed at this stage, at any time and without notice. Implementers can expect nothing, because the design may change or disappear. An extension enters Experimental in one of two ways: an Extension Maintainer adds it, or any Maintainer creates a repository with the `experimental-ext-` prefix.